A scheduled task in Claude Cowork can run a custom skill automatically. This prompt runs /decision-log, a saved skill that turns a thread into a decision log entry:

```
Set up a scheduled task for weekdays at 5pm: check #marketing-ops and #leadership for threads with a :decided: reaction since the last run, run /decision-log on each, and append to decision-log.md in Decisions.
```

When the folder is on your computer, keep the computer on and awake with the Claude desktop app open.